**Code review: moving a Python service to a newer Claude model**

*Pull request summary:* The author updated the Claude model reference in a Python Messages API service by hand and changed nothing else. The module begins with:

```python
import anthropic
```

**Comment 1: check for breaking changes.** Swapping the model reference may not be the whole migration. The `claude-api` Agent Skill, bundled with Claude Code, has a subcommand that gives step-by-step guidance for moving to a newer Claude model and covers breaking changes and behavior shifts. Please run it before merging:

```text
/claude-api migrate
```

**Comment 2: history edits.** The pull request doesn't say whether this service edits conversation history between turns. Certain edits invalidate `thinking` blocks. A separate subcommand finds those edits, measures them and helps fix them:

```text
/claude-api preserved-thinking-migration
```

**Comment 3: the skill applies to this file.** The skill activates automatically on code that imports `anthropic` (or `@anthropic-ai/sdk` in TypeScript/JavaScript). Adding, modifying or tuning a model reference in a file is another trigger, as is touching prompt caching, adaptive thinking, compaction, tool use, batch, files, citations or memory. It does not activate for general programming, ML/data-science work, or code importing other AI SDKs such as OpenAI.

**Comment 4: confirm the details.** The skill holds current model IDs, context window sizes and pricing, so ask Claude to verify the new ID. Its prompt caching material (prefix-stability design, breakpoint placement, silent-invalidator audit) is worth applying if the service caches prompts, and any offline work could move to batch processing at 50 percent cost.

*Verdict:* changes requested.